# Annotated script: a minimal `checkout` hook using host authentication

This Bash hook is for a Claude Code self-hosted runner (public beta, Team and Enterprise plans). `checkout` is the lifecycle hook that runs per repository instead of the runner's own clone and fetch.

```bash
#!/usr/bin/env bash
set -u
fail() { echo "$1" >&2; exit 1; }
ref=${CLAUDE_RUNNER_REPO_REF:-}

git clone -q "$CLAUDE_RUNNER_REPO_URL" "$CLAUDE_RUNNER_CHECKOUT_PATH" \
  || fail "Clone failed"
if [ -n "$ref" ]; then
  cd "$CLAUDE_RUNNER_CHECKOUT_PATH" || fail "Checkout path missing"
  git fetch -q origin "$ref" && git checkout -q --detach FETCH_HEAD \
    || fail "Could not check out the requested revision"
fi
```

**No credential step.** The script leans on the host's existing git authentication, which can be an SSH agent, a credential helper, or `.netrc`. This is the fallback to minting a per-session clone credential from the session's identity.

**The `fail` function.** When the session pushes results to this repository, a non-zero status other than `108` fails the session and the user sees the end of stderr. The function therefore prints one short reason as the final line and exits non-zero.

**No `set -x`.** Tracing should be removed before deployment, and secrets must stay out of stderr.

**Every step is checked.** Exiting 0 with no usable checkout also fails the session for such a repository.

**When the message is replaced.** If the fetch prints `couldn't find remote ref` within roughly the final 4 KB of stderr, the runner reports a missing branch for a repository the session pushes to, in place of the stderr tail.

**The empty ref.** An empty `CLAUDE_RUNNER_REPO_REF` means the default branch, which the clone already provides.